**I was sure Claude Code always asks before running a plugin's header command, but I typed `/plugin install` and only saw the command afterward. Did something go wrong?**

Nothing went wrong. On Claude Code v2.1.339 or later, two typed forms of `/plugin install` run a plugin's `headersHelper` command (which prints HTTP headers for an archive download) or its `command` source without a prompt, then show it to you afterward:

- `<plugin>@<marketplace>`, typed or picked from the command's suggestion list, when the marketplace is the official one or is declared in user settings, a `--settings` file, or managed settings
- A git address such as `owner/repo`, alone or after `--marketplace`

To review a `headersHelper` command before it runs, install from the plugin's own view in `/plugin` or run `claude plugin install` in your shell.